`advisor_tool_result` blocks go back to the Claude API exactly as received, inside the full assistant content, on later requests of a conversation. These blocks come from the advisor tool (beta) and hold the advisor model's guidance for the executor model. The mechanics are identical for any advisor model. With the newest Opus model, `claude-opus-5-6`, as the advisor, the block's `content` is the encrypted `advisor_redacted_result` variant. On the next request, the server decrypts it and renders the advice into the executor's prompt.